After a city's pothole-report sorter moved from Claude Haiku 4.5 to Claude Haiku 5.5, extra blocks of type `thinking` began showing up ahead of some labels. The request body was unchanged apart from the model ID.

The two Haiku models have opposite defaults. Claude Haiku 4.5 (`claude-haiku-4-5-20251001`) doesn't think unless asked, and it supports only manual extended thinking (`type: enabled` with `budget_tokens`). Claude Haiku 5.5 (`claude-haiku-5-5`) uses adaptive thinking whenever the `thinking` parameter is left out, so Claude determines when and how much to think.

To get labels with no thinking on Haiku 5.5, the sorter disables it explicitly:

```json
{
  "model": "claude-haiku-5-5",
  "max_tokens": 1024,
  "thinking": {"type": "disabled"},
  "output_config": {"effort": "low"},
  "messages": [{"role": "user", "content": "Label as minor or urgent: deep hole at the Elm St bus stop."}]
}
```

This setting works at `high` effort or below.